# Required Settings and Runtime Values in the Zoom Video SDK: A Comparison

The Zoom plugin for Claude, published in Anthropic's knowledge-work-plugins repository, distinguishes between Video SDK values that a developer must configure and values that appear while the app runs. The table sets two required settings that relate to tokens beside the runtime values.

| Name | Status | Purpose | Origin |
| --- | --- | --- | --- |
| `ZOOM_VIDEO_SDK_SECRET` | Required, server only | Token/signature generation | App Credentials of the Video SDK app in Zoom Marketplace |
| `VIDEO_SDK_TOKEN_ENDPOINT` | Required | URL that clients call for a short-lived token | Backend deployment config |
| `VIDEO_SDK_SESSION_NAME` | Runtime | Session/topic identifier | Created by the app's workflow |
| `VIDEO_SDK_USER_NAME` | Runtime | Display name in the session | App user profile/context |
| `VIDEO_SDK_TOKEN` / `VIDEO_SDK_JWT` | Runtime-only | The token itself | Generated server-side |

The token-related rows fit together. The secret stays on the server and serves token generation. The token, named `VIDEO_SDK_TOKEN` or `VIDEO_SDK_JWT`, is generated server-side and is short-lived. A client obtains it by calling the URL stored in `VIDEO_SDK_TOKEN_ENDPOINT`.

Session name and user name have a different origin from all of these. Neither is looked up in Zoom Marketplace or in deployment config: the app's workflow creates the identifier of the session or topic, and the app's user profile or context supplies the name shown for a participant. The plugin's Video SDK reference lists those two among the standard `.env` keys with the status "Runtime", while it places the token under a separate heading for runtime-only values.